Porting a computer tool to Claude Opus 5.5 on the Claude API mostly means removing things: the beta header goes, the tool's `name` goes, and the display size goes. The type changes as well, because `computer_20251124` draws a 400 reading `'claude-opus-5-5' does not support tool types: computer_20251124.`, after which `Did you mean one of` introduces the accepted types. What remains in the `tools` entry is a single field, `{type: "computer_toolset_20260801"}`.